Anthropic's Responsible Disclosure Policy is the document that security researchers are asked to review when they want to report a security vulnerability to Anthropic. The policy includes a section titled "How to Submit a Report," which is the part that deals with submitting a finding. Model safety issues in Claude, such as jailbreaks, have a different route, the Model Safety Disclosure Program on HackerOne.